A freelance web developer works alone, so nobody is around to look over the reusable instructions he wrote for Claude Code. He wants a second opinion before handing the plugin to a client. The skill-development skill in Anthropic's plugin-dev plugin recommends the skill-reviewer agent for this, as part of validating and testing a skill. He invokes it with a plain request:

```
Ask: "Review my skill and check if it follows best practices"
```

The skill-reviewer agent checks three things: description quality, content organization, and progressive disclosure. The description matters because the `name` and `description` in the YAML frontmatter of SKILL.md determine when Claude will use the skill. Progressive disclosure is the practice of keeping SKILL.md lean and moving detailed content into the references/ directory, which is loaded only as needed.